**Do scheduled Claude Tag runs get handled differently from someone typing a request? I figured unattended jobs must have the API keys loaded in.**

They're handled the same way, and the keys aren't loaded in. Every Claude Tag request in a Slack channel follows one path, whether a person typed it or a schedule triggered it. The request runs in an isolated sandbox, and the credentials you provision aren't placed in that sandbox. Those credentials sit in a separate credential store. When an outbound request matches a rule, Agent Proxy, the network layer between the sandbox and external hosts, retrieves the credential and injects it outside the sandbox. A scheduled run gets no special exception to this arrangement.